A site reliability engineer supports a warehouse inventory assistant hosted on Google Cloud. Before any application code is changed, she wants to produce the workload's identity token from a shell and look at it, and she would rather use a familiar command than type a long metadata URL.

The token is the input to Workload Identity Federation (WIF), the Claude Platform feature that exchanges a Google-signed identity token for a short-lived Claude API access token. The gcloud CLI is an alternative to the raw metadata request:

```bash
gcloud auth print-identity-token \
  --audiences="https://api.anthropic.com" \
  --include-email
```

`--audiences` takes the audience to be registered with Anthropic, here `https://api.anthropic.com`. `--include-email` puts the service account address in the token, which matters because the federation rule (the Anthropic resource that matches token claims) should match on both `sub` and `email`. The printed token is what gets exchanged at `POST /v1/oauth/token`.